# Worked example: a Workspace report on Google Cloud (Anthropic managed)

A platform team that uses Claude on Google Cloud, Anthropic managed, wants a table of its Workspaces with names, tags and creation dates. The organization's default Workspace belongs in the table.

**Request.** The List Workspaces call goes to `claude.googleapis.com`, under the team's project, and authenticates with an access token printed by gcloud. Because `include_default` is false unless set, the team adds `include_default=true`:

```bash
curl "https://claude.googleapis.com/v1/projects/$ANTHROPIC_GOOGLE_CLOUD_PROJECT/locations/global/claudeOrganization/invoke/v1/organizations/workspaces?include_default=true" \
    -H 'anthropic-version: 2026-10-21' \
    -H "Authorization: Bearer $(gcloud auth application-default print-access-token)"
```

**Columns.** Each entry in the response's `data` array is a Workspace object. The example Workspace for this endpoint offers these fields for the table:

- `id`, such as `wrkspc_01AbCdEfGhJkLmNpQrStUvWx`, and `name` identify the row.
- `tags` holds pairs such as `"env": "prod"` and `"team": "platform"`.
- `created_at` and `archived_at` are timestamps.
- `display_color` holds a value such as `#6C5BB9`.
- `data_residency` groups `allowed_inference_geos`, `default_inference_geo` and `workspace_geo`.
- `compartment_id`, `external_key_id` (an `ekey_` ID) and `user_profile_id` (a `uprof_` ID) are further identifiers.
- `type` is `"workspace"`.

**Completeness.** With no `limit` in the request, the first page holds up to 20 Workspaces. If `has_more` comes back true, the team repeats the call with `after_id` set to the returned `last_id`. Archived Workspaces stay out of this report, since the request leaves `include_archived` at its default of false.